**Cached access token suddenly rejected after another worker ran**

*We have several workers sharing each customer's OAuth token for linked billing. One of them refreshed, and now the others fail authentication. Is the token broken?*

The token those workers hold has most likely been superseded. With Claude Platform linked billing, which is in beta on the Claude API, a 401 `authentication_error` on a request carrying a customer's access token tells you that this token has stopped working. There are three possible reasons: it expired, a refresh replaced it, or it was revoked. Your description matches the second.

Have the failing workers load the customer's newest access token and send the request again, or refresh the OAuth tokens. Relinking is needed only when the user profile shows **Unlinked**, you have no refresh token, or refreshing returns `invalid_grant`.